A corporate trainer complains that the captures of his Zoom workshops show people's faces but never his slides. The developer responsible had assumed that asking for video would include whatever the presenter put on screen.

The zoom-rtms skill, found in the partner-built Zoom Plugin in the anthropics/knowledge-work-plugins repository, says that screen share is separate from video in Zoom Realtime Media Streams (RTMS) and must be subscribed to separately. The two differ in two places. Screen share messages use `msg_type` 16, while video uses 15. The media flag, the value that selects a media type, is 4 for screen share and 2 for video.

The developer therefore has to add the share flag and handle `msg_type` 16 alongside 15. The skill says media flags are bitmasks combined with OR, so video plus share is `2|4`. Details are in the screen share part of `references/media-types.md`.